Sales at Hannah's coffee equipment business have fallen for three weeks, and no single report explains it. The cause could sit in her Shopify store, her Amazon listings, her email program or her shopping feed, and finding it means following one clue to the next across several systems.

The Windsor.ai for E-commerce plugin for Claude includes `ecommerce-analyst` for this kind of job. It is described as an e-commerce analyst for Windsor.ai, meant for multi-step work across Shopify, Amazon Seller Central, WooCommerce, BigCommerce, Klaviyo and Google Merchant Center. Diagnosing a drop in sales is an example that the plugin's listing itself gives. Hannah's suspects correspond to four of those six platforms: Shopify, Amazon Seller Central, Klaviyo for email and Google Merchant Center for the feed.